**Q: If the model wants weather for two cities during MCP sampling, can one result hold both tool calls?**

Yes. In Model Context Protocol (MCP) version 2026-07-28, the `CreateMessageResult` that a client returns for `sampling/createMessage` can carry several `tool_use` blocks in a `content` array. Its `stopReason` is `"toolUse"`, meaning the model wants to use one or more tools:

```json
{
  "role": "assistant",
  "content": [
    {"type": "tool_use", "id": "call_abc123", "name": "get_weather", "input": {"city": "Paris"}},
    {"type": "tool_use", "id": "call_def456", "name": "get_weather", "input": {"city": "London"}}
  ],
  "model": "claude-3-sonnet-20240307",
  "stopReason": "toolUse"
}
```

Both blocks call `get_weather`, each with its own `id` and `input`. `CreateMessageResult` is deprecated as of protocol version 2026-07-28 (SEP-2577) and stays in the specification for at least twelve months.